**Which field gives the group type of a Claude rate limit?**

When a tool lists organization or workspace rate limits through the Admin API, or sets a workspace's limits and inspects the reply, it may need the group type in the response. Under Claude API version `2026-10-21` that value is at `group.type`; the former `group_type` field is no longer included. The request side stays the same, so list calls that pass the `group_type` query parameter need no edit.